After a refactor, an email-drafting plug-in seems to get less benefit from prompt caching on the Claude API. Its developer suspects that something shifts from one request to the next and is about to dump whole payloads into log files. Cache diagnostics, used through `/v1/messages` with `diagnostics`, supports that comparison on the platform side.

The prompts and Claude's outputs are not stored. To allow a comparison against the next request, a fingerprint made of cryptographic hashes and token-count estimates is retained briefly.

That fingerprint shapes the feature's eligibility in the Messages API. For zero data retention (ZDR), both Legacy ZDR and the beta Enterprise Frontier Safeguards (EFS) ZDR, it is rated "Yes (qualified)", meaning that a bounded technical artifact is kept briefly so the feature can function. Cache diagnostics is not eligible for HIPAA readiness, although prompt caching itself is.